**How It Works, When to Use This, Limitations & Considerations, Troubleshooting**

These are the first four of the seven optional notebook sections named by the cookbook-audit skill in Anthropic's claude-cookbooks repository. How It Works gives a brief explanation of the underlying mechanism. When to Use This describes appropriate use cases and contexts. Limitations & Considerations records caveats, failure modes, and constraints. Troubleshooting collects common issues and their solutions.